**I set `toolset_name` to `browser_toolset_20260801` on my results, matching what I declared in `tools`. Rejected. What's the right value?**

Use `"browser"`. The dated string is the `type` of the browser use tool's entry in `tools`. A `tool_result` that answers a member call, such as `left_click` or `navigate`, must carry exactly `"toolset_name": "browser"`:

```json
{
  "type": "tool_result",
  "tool_use_id": "toolu_01EgTXj1FjE2FCTt2zNFWLao",
  "toolset_name": "browser",
  "content": [{ "type": "text", "text": "Clicked element ref_5." }]
}
```

The Claude API returns `invalid_request_error` for three mistakes with this field: a different value on a member result, a missing field on a member result, and the field appearing on a result whose call wasn't a member call. Results for your own tools therefore go without it.